**Labelling credential fields in tres-wallets-upload**

The tres-wallets-upload skill, part of the TRES Finance plugin for Claude Code, gives Claude two labelling rules for exchange credential fields. When a field's name (`field.name`) contains "secret", "private", "signing" or "passphrase", Claude notes that the value will be stored securely. When a field is optional, as with an OKX sub-account, Claude marks it clearly as `(optional)`. Both rules apply in step EX-3, where credentials are collected in conversation.